A single true-or-false "busy" flag drives the loading spinner in a workout-planning app. It can't tell a brief hiccup from a dead conversation, so users see error screens for problems that clear up on their own.

Each session in Claude Managed Agents (beta, header `managed-agents-2026-04-01`) already reports one of four statuses:

- `idle`: the agent is waiting for input.
- `running`: the agent is actively executing.
- `rescheduling`: a transient error occurred and is being retried automatically.
- `terminated`: the session has ended, through an unrecoverable error or archiving.

The app can keep its spinner for both `running` and `rescheduling`, since the retry needs nothing from the developer. Completed work leads to `idle`, although `idle` can also appear while a workflow run remains open. With the Python SDK:

```python
retrieved = client.beta.sessions.retrieve(session.id)
show_spinner = retrieved.status in ("running", "rescheduling")
```